`model_context_window_exceeded` is one of two stop reasons that an application migrating from Claude Opus 4.1 or earlier to Claude Fable 5.2 has to handle, and `refusal` is the other. A stop reason is the value in a Messages API response that reports why generation ended. Add handling for both values to the code that processes responses. The same migration step includes reviewing the application's prompts against Anthropic's prompting best practices.